A call to `POST /v1/organizations/invites` in a Claude Enterprise (claude.ai) organization does two things: it emails an invitation to the given address, and it responds with the invite object. That object includes `expires_at`, a timestamp that the server assigns. The request's `role` accepts exactly two values, `user` and `managed`. The endpoint belongs to the Admin API, under `https://api.anthropic.com/v1/organizations/`.

```python
import anthropic

client = anthropic.Anthropic()

invite = client.organization.invites.create(
    email="designer@example.com",
    role="user",
)

print(f"expires_at: {invite.expires_at}")
```

The Python SDK example prints the expiry that the server chose.